**Changing directory once and staying there**

Multistep shell work depends on earlier steps still counting. When Claude sends `cd /tmp` through the Claude API bash tool (`bash_20250124`), a later relative path should resolve inside `/tmp`, and environment variables should remain set as well. The application gets this behavior by feeding all commands to one bash process that it keeps alive, known as a persistent session. The Python sequence below relies on it:

```python
# Commands run in the same session maintain state
commands = ["cd /tmp", "echo 'Hello' > test.txt", "cat test.txt"]
```